**I assumed the MCP Inspector always encrypts the secrets it saves. Is that right?**

Not always. MCP Inspector v2 puts secrets in the OS keychain, the operating system's credential store, whenever one is available. On a host with no keychain, it switches to a file, and that file is plaintext unless you supply a key. The switch is automatic, so you can end up with unencrypted secrets on disk without having chosen it. Examples of hosts where the keychain cannot be reached include Linux without libsecret or a running Secret Service, a headless server or SSH session with no D-Bus session, and Android/Termux. On those, the fallback file is `~/.mcp-inspector/secrets.json`. If you run the Inspector somewhere like that, provide a key.